# Briefing: Browser Compatibility Guidance in the Zoom Plugin for Claude

Anthropic's knowledge-work-plugins repository on GitHub includes a partner-built Zoom plugin, kept under `partner-built/zoom-plugin`. Its README describes it as "A Claude plugin for planning, building, and debugging Zoom integrations." According to the same README, the plugin helps a developer pick the right Zoom surface, shape an implementation, debug failures, and reach the right Zoom references without reading the whole documentation tree first.

The plugin's content is organized into skills, which live in the `skills/` directory. One of them is the cobrowse-sdk skill, and its troubleshooting folder holds a short page on browser compatibility at this path:

```
partner-built/zoom-plugin/skills/cobrowse-sdk/troubleshooting/browser-compatibility.md
```

That page gives its advice in one sentence: "Validate your supported browser matrix and test privacy/cookie constraints that may affect sessions." The sentence contains two separate tasks. The first concerns the browser matrix, meaning the set of browsers that an integration claims to support, which the developer is told to validate. The second concerns privacy and cookie constraints, which should be tested because they may affect cobrowse sessions. The wording is conditional: such constraints may have an effect on sessions, and testing is how a team finds out whether they do.

The browser compatibility page does not list particular browsers or particular cookie settings. For further reading it names two other references, titled "Features (official)" and "Get Started".